**Q: Which AI features does the Zoom plugin's AI Integration guide list, and what data does each one need?**

There are five use cases, each mapped from an input to an output, in the AI Integration guide of the Zoom plugin (partner-built folder of Anthropic's knowledge-work-plugins repository):

| Use case | Input | Output |
|---|---|---|
| Transcription | Audio stream | Real-time text |
| Sentiment | Audio/transcript | Mood indicators |
| Summarization | Transcript | Meeting summary |
| Action items | Transcript | Task list |
| Translation | Audio/transcript | Multi-language |

Transcription is the only one that starts from the audio stream alone. Summarization and action items both work from a transcript, while sentiment and translation can take either audio or a transcript.